A managed-agent session with no open Office app has no live Excel workbook to drive. For that situation, the Claude marketplace's Earnings Reviewer plugin includes a skill that works headless: it writes the spreadsheet straight to disk as a .xlsx file rather than controlling a workbook open in Excel. The skill that does this is named xlsx-author.